Two credentials can get different results for the same flagged message on Claude Platform. If the message was sent with a user profile, an access token is turned away with a 404 error, while an Enterprise Admin API key may succeed. That success isn't guaranteed: it holds for some of those keys in some organizations. This is how Anthropic's beta Safety Cases API treats user-profile messages.